**When the money runs out on a budgeted Claude Managed Agents session, does it get cut off mid-response? I'm writing monitoring and need to know what to watch for.**

It isn't cut off mid-request. Claude Managed Agents (beta) enforces a session's budget cap between model requests, so the request that crosses the cap finishes first. The session then pauses and goes idle with the stop reason `budget_reached`, which is the value your monitoring should look for.

Because that last request is allowed to complete, the session's final list cost (its consumption priced at public list rates) can land a fraction past the cap set in `max_list_cost`. A small overshoot on a session capped at `"500"` cents ($5) is therefore expected behavior.